In /loop, Presien's agentic intelligence platform, Claude reaches site data through MCP servers. When /loop identifies a cluster of high-risk detections on a site, Claude pulls the relevant events, cross-references them against the company's documentation and determines what action is needed. A safety manager can also query /loop directly, for example: "Where are my highest risk activities across all sites this week and what should I do about it?"